A museum's collections team has a daily Claude job that drafts exhibit label text, and the curators like to look back at old drafts. The developer's plan is to store nothing and fetch a conversation from Anthropic only when someone asks for it.

Fetching on demand is risky here. A user can delete a scheduled task at any time, and doing so deletes the sessions that its runs started. They cannot be recovered through the Compliance API, and the Activity Feed does not record the deletions.

A recurring export fits better. In a Claude Enterprise organization, use a Compliance Access Key with the `read:compliance_user_data` scope to call the remote session list on a regular schedule, retrieve the transcripts that must be kept, and save them in the museum's own storage. The list covers cloud runs of Cowork scheduled tasks but omits most runs of Claude Code cloud scheduled tasks.